**Migration note: moving an EFS bucket script from cURL to the Go SDK**

A platform team scripted its customer-owned storage setup with cURL and now wants it in Go. Customer-owned storage belongs to Enterprise Frontier Safeguards (EFS), which is in beta, and keeps a workspace's Sealed Safety Data in a bucket in your own cloud account, here on Google Cloud Storage. The Admin API requests stay the same, but the work of authenticating them moves.

*Before.* With cURL, each request carries all its headers explicitly. The `org:admin` access token comes from the environment and travels as a bearer token:

```bash
curl "$REQUEST_URL" \
  -H "authorization: Bearer $ANTHROPIC_AUTH_TOKEN" \
  -H "anthropic-version: 2026-10-21" \
  -H "anthropic-beta: efs-2026-10-01"
```

*After.* The Go SDK adds the credential and `anthropic-version` itself. For External Storage requests (an External Storage is Anthropic's record of your bucket, not the bucket), it adds `anthropic-beta: efs-2026-10-01` too.

Three things need attention during the port:

1. **The environment.** The cURL command names the variable that it sends. The SDK chooses, and it prefers the API key when `ANTHROPIC_API_KEY` and `ANTHROPIC_AUTH_TOKEN` are both set. Keep the token and remove the key:

   ```bash
   unset ANTHROPIC_API_KEY
   ```

2. **Workspace requests.** A workspace request that sets `inference_data_privacy`, such as attach or detach, gets no automatic beta header. Pass `efs-2026-10-01` to the SDK on those calls.

3. **Refusals.** A refused request makes the Go call fail with an error, and that error's text contains the full response body. Read `error.details.error_code` from it.